The app's own log in Claude Desktop on 3P covers brokered Microsoft Entra ID sign-ins, which are sign-ins run through the operating system's native identity broker instead of a browser or device code. It records when such a sign-in was attempted and the error that the attempt returned. This log is separate from the diagnostic log that the broker writes outside the app, which is found in Event Viewer on Windows and in the unified log on macOS.